**Recognizing a host that a Claude Code cloud environment may not allow**

A cloud environment's network access setting decides which hosts a Claude Code cloud session can reach, and it is the thing to check when certain tunnel errors appear in an Anthropic-hosted session. Confirm that the host is allowed if either of two tools complains in these words: Chrome with `net::ERR_TUNNEL_CONNECTION_FAILED`, or `curl` with `CONNECT tunnel failed, response 403`.